**Briefing: the AWS Continuum plugin on the Claude marketplace**

AWS Continuum is a plugin with a listing on the Claude marketplace, at claude.com/marketplace/plugins/aws-continuum. Its subject is security risk in software, and the listing presents it as something users work with directly from their coding agent.

**The four actions.** The listing names four things that users can do with security risks through AWS Continuum, in this order:

1. Discover them.
2. Prioritize them.
3. Validate them.
4. Remediate them, meaning fix them.

**Scope.** These four actions apply "across the software development lifecycle," the term for the stages that software passes through as it is developed. The listing describes the scope as the lifecycle as a whole, without singling out one stage.

**Place of use.** The listing's phrase for where the work happens is "right from your coding agent." Discovery, prioritization, validation and remediation are all described as reachable from there.

**Claimed outcome.** According to the listing, AWS Continuum lets users see which security risks are real, and it lets them drive each one to a tested fix. The listing's own sentence reads: "See which risks are real and drive each one to a tested fix." This is the listing's claim about the plugin, and it has two parts: telling which risks are real, and carrying each through to a fix that has been tested.